**A connector approval returned 503. I assumed that rolls everything back, so can I treat it as never having happened?**

Don't assume a rollback. Approve Connector Request, in the beta Connectors API for Claude Enterprise, works in steps that each take effect on their own. A `503` means the call may have stopped part of the way: a Connector it enabled stays enabled, and members it approved stay approved. Repeating `POST /v1/organizations/connector_requests/{directory_connector_id}/approve` finishes the work.

One variant is more specific. A `503` with error code `block_not_removed` means everything was done except removing the Connector Request Block, the setting that keeps members from asking for the connector. To finish, either repeat the call or delete the Connector Request Block.